Letting a Claude app eval run round after round with nobody watching requires the hillclimb loop (`/claude-api hillclimb`) to allowlist the runner command. From a security standpoint, that allowlist entry is the boundary. A second mechanism in the Claude API skill's runner is easy to mistake for one, but it only reveals whether the files it digests have changed, and it misses `node_modules/` and unlisted files. That mechanism is the harness-integrity sha in `runner-scaffold.mjs`.